Equality is required for scalars, identical length and element-wise matches are required for arrays, and objects need each expected key to appear in the actual value and match recursively. Those three conditions apply when a test compares an expected message with the message accumulated from a stream. They belong to the deep-subset rules that `fixtures/README.md` in anthropics/anthropic-sdk-php sets out for the shared accumulator fixtures of the Anthropic SDKs.